The implementation notes of `create-settings-command.md`, an example Claude Code command in Anthropic's plugin-dev toolkit, say: "Always validate user input before writing". The thing being written is the plugin's settings file. Four checks are listed:

- Check that the mode is valid; the example's modes are strict, standard and lenient.
- Validate that numeric fields are numbers.
- Ensure that paths don't have traversal attempts.
- Sanitize any free-text fields.